**Q: What's a sensible default tool config for a new Claude Managed Agents agent?**

Enable the prebuilt tools through `agent_toolset_20260401`, set the toolset's permission policy to `auto`, and leave both web tools, `web_fetch` and `web_search`, disabled. That is the recommended starting point:

```json
{
  "tools": [
    {
      "type": "agent_toolset_20260401",
      "default_config": { "enabled": true, "permission_policy": { "type": "auto" } },
      "configs": [
        { "name": "web_fetch", "enabled": false },
        { "name": "web_search", "enabled": false }
      ]
    }
  ]
}
```

Here `default_config` applies to all tools, and `configs` overrides it for the two named ones. The agent keeps bash and the file tools. Turn a web tool on only when the job needs it.